Linked accounts and projects are the only places from which you should send user profile IDs on Amazon Bedrock and Claude Models on Google Cloud (Google managed). For Amazon Bedrock, that means AWS accounts linked to the organization that creates your user profiles. For the Google managed platform, it means Google Cloud projects linked to that organization. The IDs attribute Claude requests to your end customers, and a successful response on either platform doesn't confirm that the ID matched one of your user profiles.